**Asking for a summary instead of a reply**

To have the Claude Messages API summarize early turns instead of answering them, send those turns alone and add one field to the JSON body:

```json
{
  "model": "claude-opus-5-6",
  "max_tokens": 16000,
  "messages": [
    { "role": "user", "content": "Help me name the main entities in the data model." },
    { "role": "assistant", "content": "Start with Recipe, Ingredient, and Step." }
  ],
  "compaction": { "type": "summarize" }
}
```

That last line is the `compaction` field (in Python, `compaction={"type": "summarize"}`), used here for keep-tail compaction, where recent turns stay out of the request and are resent verbatim later. Both this call and the follow-up that starts with the returned block carry the beta header `compact-2026-09-04`.